**We keep staging and production in separate workspaces on Claude Platform on AWS. If the staging role gets `AnthropicInferenceAccess`, it stays in staging, right?**

It doesn't. Every AWS managed policy for this platform applies to `Resource: "*"`. That holds for `AnthropicFullAccess`, `AnthropicReadOnlyAccess`, `AnthropicInferenceAccess`, `AnthropicLimitedAccess` and `AnthropicSelfHostedEnvironmentAccess`. They differ in which actions they grant, and none of them confines a principal to one workspace.

To hold the role to staging, write a custom policy and set `Resource` to the staging workspace's ARN, which has this format:

```text
arn:aws:aws-external-anthropic:{region}:{account-id}:workspace/{workspace-id}
```

The region is the one the workspace is bound to, and the last segment is the `wrkspc_...` workspace ID.